Two contractors on one project complain that Claude Code can't watch their build output in the background, though colleagues do this daily. Rafael connects through Amazon Bedrock on an older install. Mei is on Windows.

The capability they are missing is the Monitor tool, and each case has its own requirement.

Rafael should check his version. Monitor requires Claude Code v2.1.310 or later on Amazon Bedrock, Claude Platform on AWS, Google Cloud's Agent Platform, or Microsoft Foundry. The same minimum holds with `DISABLE_TELEMETRY` or `CLAUDE_CODE_DISABLE_NONESSENTIAL_TRAFFIC` set. This version requirement applies when feature-flag fetching is off. If his install is older than v2.1.310, he needs to update.

Mei should check for Git Bash. On Windows, Claude Code offers Monitor only when Git Bash is installed.